Five control groups (Spacing, Color, Typography, Shadow/Border and Interaction) fill the left column of a design playground, an HTML page for exploring visual design choices. To their right, the user sees the component or layout rendered live, inside a mock page or as an isolated card, and underneath it finds the generated prompt and a button labeled "Copy Prompt". This arrangement comes from the design-playground template in the playground skill, part of the Playground plugin in anthropics/claude-plugins-official.